**Everything the API can do to a vault**

Over its life, a vault in Claude Managed Agents (a beta feature) can be made, found in a listing, inspected, changed, deleted or archived. Those six actions on the credential container each have one operation. Making one is CreateVault, and listing them is ListVaults. Its details come from GetVault, and changes go through UpdateVault. DeleteVault deletes it, while ArchiveVault archives it. In the Python and TypeScript SDKs, the matching methods on `client.beta.vaults` are `create`, `list`, `retrieve`, `update`, `delete` and `archive`.